Marisol runs operations for a regional furniture retailer. Her team argues things out in Slack, and afterwards she spends an hour copying the good parts into a document that people can actually use. A summary pasted back into the chat would not help, because she needs something with a shape and a purpose.

Claude Tag fits this job. It turns a Slack discussion into the artifact that Marisol names: a decision doc, a customer reply, a status memo, a filed ticket, a planning outline or a hosted web page. In Claude Tag, an artifact means a generated document, page, chart or file that Claude posts or links in the thread for the team to use, as opposed to a chat reply. Marisol mentions `@Claude` in the discussion and states which deliverable she wants, and that request determines what comes back.